A developer of a property-listing tool has customer approval working: a brokerage's admin approves the app on Claude's page, and the browser returns to the product carrying a code. She isn't sure whether that code is the final result to keep.

It is an intermediate step. In Linked billing, a beta Claude Platform OAuth feature, `auth.claude.com` redirects the browser back with a one-time code after approval, and the browser delivers it to the product's back end. The back end then sends the code to `auth.claude.com` in the code exchange. It gets back OAuth tokens and the ID of the connection, which is the tie between the brokerage's Claude organization and the app. After that exchange, Anthropic can bill the brokerage's organization for requests that the back end makes for it.